Daniel works in people operations and manages onboarding for new hires. Steps such as laptop delivery slip, someone mentions it in the channel, and the tracker never gets updated.

Claude Tag can check for this every morning through a routine, which is recurring work that Claude runs on a schedule using the tools connected to the channel. Daniel sets it up with this message:

```
@Claude every weekday at 9am, compare the onboarding tracker with what was said in this channel yesterday, and post only what needs attention: anything overdue, and anything the thread says has slipped that the tracker still shows on time. Name the owner, link the message, and suggest a next step. If nothing needs attention, post nothing.
```

The request gives Claude the schedule, the two sources to compare, the items to look for, the contents of each post, and the behavior on a quiet day.